**Worked Example: Claude Code Setup on a React Project with Authentication Code**

Suppose a developer maintains a React application that also contains authentication code, and has installed Claude Code Setup, a plugin from the Claude marketplace on claude.com that recommends Claude Code automations suited to a particular codebase. The developer types one of the example prompts from the plugin's listing:

> "help me set up Claude Code"

The prompts "recommend automations for this project" and "what hooks should I use?" are also given as ways of invoking the plugin's automation recommender, the feature that produces the suggestions.

**Detection.** The plugin begins by establishing the project type. Its evidence is package.json, the project's language files and the layout of its directories. What it finds there tells it the tech stack, that is, the technologies in use, and its suggestions are then targeted at that stack.

**Matching.** The listing illustrates this targeting with two examples, and this imagined project meets the condition for each:

| What the plugin finds | Example recommendation in the listing |
|---|---|
| A React project | Playwright MCP |
| Authentication code | security-reviewer subagents |

The first recommendation follows from the framework that the project uses. The second follows from a kind of code that the plugin detects in the project. Both pairings are the listing's examples of how suggestions depend on the codebase, so each is tied to its condition: Playwright MCP to React, and security-reviewer subagents to detected authentication code.